Running tool-execution servers and isolating each job has become a chore for a small team whose agent assembles translation packages for mobile games. They would like someone else to host that machinery and keep the agent's setup between jobs.

Claude Managed Agents (beta) fits this. It is an Anthropic-hosted surface for server-managed, stateful agents. Anthropic hosts the tool execution, agent configs persist, and every session gets its own sandbox.

One check comes first, because not every platform supports Managed Agents. On a platform without support, the alternative is the Messages API with tool use. The `claude-api` skill, an Agent Skill bundled with Claude Code, documents these deployment constraints, so the team can ask it directly:

```text
/claude-api which platforms support Managed Agents, and what do we use if ours does not?
```